MCP connector toolset deferral on the Claude API is switched on with this setting:

```text
default_config: {defer_loading: true}
```

It defers the MCP server's tools so that their definitions load only when needed. Anthropic applied it to a public GitHub MCP server on an earlier Claude model and saw a lower run cost at the same accuracy. One warning came from the same test: when the toolset was deferred and the request contained no tool search tool, no run called the server's tools.